**Retrospective: the form check that we moved out of prose**

*What we had.* Our custom Agent Skill for order forms described its validation rules in paragraphs of Markdown inside `SKILL.md`, the Skill's main instruction file. With no script in the directory, checking a form meant that Claude had to generate validation code during the task, and that code consumed tokens each time.

*What we misjudged.* We had treated all Skill content as interchangeable text. In the filesystem model of Agent Skills, each type has its own job. Instructions are for flexible guidance, code is for reliability, and resources are for factual lookup. Validation called for reliability, and we had written it as guidance.

*What we changed.* We wrote the rules once as `validate_form.py`, bundled it in the Skill directory, and had `SKILL.md` tell Claude to run it.

*How it works now.* Claude reaches everything in a triggered Skill through bash:

1. One command reads `SKILL.md`, bringing the instructions into the context window.
2. Further commands read any files that those instructions reference, such as `FORMS.md` or a database schema.
3. A script named in the instructions is executed.

At the third step, the source of `validate_form.py` never enters the context window. Claude gets back only what the script outputs: "Validation passed", or a specific error message.

*What we gained.* A ready-made script gives a deterministic operation, and it is far more efficient than having Claude write equivalent code mid-task, because the output is the only part that costs tokens. We now look for other fixed procedures to handle this way, on the model of utility scripts like `fill_form.py` or `validate.py`.